# Compaction in the Claude Agent SDK

An agent built on the Claude Agent SDK accumulates context across turns: prompts, responses, tool inputs and tool outputs all stay in the session. As the conversation nears the auto-compact window, the SDK compacts it without being asked. Older history is condensed into a summary to free space, while the latest exchanges and the key decisions are kept intact. Your code can observe the event, because the stream carries a message with `type: "system"` and `subtype: "compact_boundary"`. Python delivers it as a `SystemMessage`, whereas TypeScript has a dedicated type for it, `SDKCompactBoundaryMessage`.

The cost of summarizing is lost detail. An instruction given in the opening prompt is part of the old history, so it may not survive. Rules that must hold for the whole session go in CLAUDE.md, loaded through `settingSources`, because that file's content is re-injected on every request.

Three mechanisms let you shape compaction:

1. **Instructions in CLAUDE.md.** The compactor, the step that writes the summary, reads CLAUDE.md as it reads any other context. A section that lists what to preserve guides it. Any clear header works, since matching is on intent.
2. **The `PreCompact` hook.** This callback runs your logic before compaction, for instance to archive the complete transcript. Its `trigger` field is either `manual` or `auto`.
3. **The `/compact` command.** Sent as a prompt string, it compacts on demand and is handled as an ordinary SDK input.

A CLAUDE.md section of the first kind looks like this:

```markdown
# Summary instructions

When summarizing this conversation, always preserve:
- The current task objective and acceptance criteria
- File paths that have been read or modified
- Test results and error messages
- Decisions made and the reasoning behind them
```